**Revoking only at the issuer that minted the grant**

A revocation request should reach the authorization server that actually issued the grant. The MCP Inspector enforces this when it revokes OAuth grants for Model Context Protocol servers: it goes ahead only where the endpoint demonstrably belongs to the minting issuer. The information comes from authorization-server metadata saved during the OAuth flow, discovered metadata included, which is what the Inspector's RFC 7009 revocation step works from.